A student who keeps pressing the hint button without explaining an approach can be made to show work first. An instructor turns this on through a policy setting that requires students to explain their thought process before hints are given. According to co-founder Yoonseok Yang, Claude then insists on seeing the student's work in Pensive, the AI teaching assistant platform that offers these instructor-controlled settings. The Claude versions mentioned in Anthropic's Pensive case study are Claude 3.5 Sonnet and Claude 3.7 Sonnet.